A developer set out to lower the bill for a Claude-based construction estimate checker and started `/claude-api cost-optimize`. That workflow sent him into eval building, and he now has test inputs, a grader and a baseline score. He is unsure whether he has drifted into a different project or should start some new command.

He needs no new command. Four claude-api skill workflows can lead into the eval-building workflow, `/claude-api build-eval`: `/claude-api hillclimb`, `cost-optimize`, `latency-optimize` and `migrate`. When one of them did, eval building does not point onward to another workflow.

The order is fixed. The commit step is finished first: file counts and sizes are quoted, and he chooses between committing the eval (recommended), committing it with transcripts, or not committing. The choice is carried out, and work then resumes in the original workflow, here `/claude-api cost-optimize`.